**Can I see an environment's network settings from the list call, or does it just give names and IDs?**

The settings are there. In the example response for the Claude API's beta List Environments method (`GET /v1/environments`), the environment's `config` has `"type": "cloud"` and contains this `networking` object:

```json
"networking": {
  "allow_mcp_servers": false,
  "allow_package_managers": true,
  "allowed_hosts": [
    "api.example.com"
  ],
  "type": "limited"
}
```

The networking type in that example is `"limited"`, `allow_mcp_servers` is false, `allow_package_managers` is true, and `allowed_hosts` has the single entry `api.example.com`. Note the two separate `type` fields: `config.type` holds `"cloud"`, while `config.networking.type` holds `"limited"`. These values belong to the example environment, so read your own from your response.